# Choosing the right Get Session Resource call for your platform

Get Session Resource is the beta Claude API endpoint that returns one resource of a Managed Agents session. Anthropic shows curl requests for three platforms. All three send `anthropic-version: 2026-10-21` and `anthropic-beta: managed-agents-2026-04-01`, and all three URLs end in `/v1/sessions/$SESSION_ID/resources/$RESOURCE_ID`. The host, the credentials and the place where the workspace is named differ.

**If you call the Claude API directly**, use an Anthropic API key:

- URL: `https://api.anthropic.com/v1/sessions/$SESSION_ID/resources/$RESOURCE_ID`
- Credentials: `-H "Authorization: Bearer $ANTHROPIC_API_KEY"`
- Workspace: the example request names none.

**If you use Claude Platform on AWS**, sign the request with AWS SigV4 (AWS's request-signing scheme) instead of sending an Anthropic key:

- URL: `https://aws-external-anthropic.$AWS_REGION.api.aws/v1/sessions/$SESSION_ID/resources/$RESOURCE_ID`
- Credentials: `--aws-sigv4 "aws:amz:$AWS_REGION:aws-external-anthropic"`, `--user "$AWS_ACCESS_KEY_ID:$AWS_SECRET_ACCESS_KEY"` and `-H "x-amz-security-token: $AWS_SESSION_TOKEN"`
- Workspace: sent as a header, `-H "anthropic-workspace-id: $ANTHROPIC_AWS_WORKSPACE_ID"`

**If you use Google Cloud (Anthropic managed)**, present a gcloud access token:

- URL: `https://claude.googleapis.com/v1/projects/$ANTHROPIC_GOOGLE_CLOUD_PROJECT/locations/global/workspaces/$ANTHROPIC_GOOGLE_CLOUD_WORKSPACE_ID/invoke/v1/sessions/$SESSION_ID/resources/$RESOURCE_ID`
- Credentials: `-H "Authorization: Bearer $(gcloud auth application-default print-access-token)"`
- Workspace: written into the URL path, next to the project.

The direct and Google Cloud requests both use an `Authorization: Bearer` header, but with different tokens. The AWS request is the only one with a region in its hostname, and the Google Cloud request uses the location `global`.